# Two gates in the Claude Security plugin: findings and patches compared

The Claude Security plugin for Claude Code has independent agents check its work at two points. One check decides whether a candidate vulnerability appears in the report. The other decides whether a drafted fix becomes a patch file.

| | Gate for findings | Gate for patches |
| --- | --- | --- |
| What is checked | A candidate finding, at any scan effort level | A fix developed in a scratch copy of the repository, away from the user's checkout and index, which are never touched |
| Who checks | Independent verifiers whose job is to disprove it | Agents independent of the one that wrote the fix |
| How | Working from the code, not from the report of it | Reviewing the project's tests against the change, and looking afresh at the diff for anything new it might introduce |
| Bar to pass | A confirmed real path to exploitation; otherwise it is called a false positive | The change addresses that one finding, introduces no new vulnerability, and leaves behaviour otherwise unchanged |
| On failure | Discarded and never shown, which keeps reports short | A short note explaining why, instead of a patch |

For patches, a change to which inputs the code accepts counts as a behaviour change.

Both gates also limit what may be claimed after passing. A finding cannot state more confidence than its verification earned, and after two of its confirming verifiers have rated it, its severity cannot be higher than they support. Code, rather than the model that produced the findings, computes the record of how thoroughly the run was verified, which makes that record checkable.

On the patch side, when the review marks the patched code as exercised by none of the project's tests, the patch notes that no project test of it was run. Its claim of unchanged behaviour then rests on review rather than on a test run.